Waiting for the Streamlit app of Anthropic's computer use demo to come up in its container takes a single line of shell, which returns once a health request succeeds:

```sh
until curl -sf localhost:18501/_stcore/health >/dev/null; do sleep 1; done
```

Each failed request is followed by a one-second pause and another try against host port 18501. The line ends the build-and-run commands of the `verify` skill, found at `computer-use-demo/.claude/skills/verify/SKILL.md` in the claude-quickstarts repository, and the path it polls is Streamlit's `/_stcore/health`.